**Python SDK: where does the container ID go? I was about to put it inside the code execution tool definition.**

Leave the tool definition alone. In the Anthropic Python SDK, `container` is a top-level argument of `client.messages.create()`, alongside `model` and `messages`. Set it to the ID from an earlier response that used the code execution tool, here `response1`:

```python
response2 = client.messages.create(
    container=response1.container.id,
    model="claude-opus-5-6",
    max_tokens=4096,
    messages=[{"role": "user", "content": "List the files in /tmp"}],
    tools=[{"type": "code_execution_20250825", "name": "code_execution"}],
)
```

The request then runs in the same sandboxed container, with the files created earlier still in place. Containers expire 30 days after creation. Referencing an expired one returns an error, so resend without `container` to get a new one.